**Q: I'm new to this, sorry! A while ago we gave one of our organization's plugins a setting for a particular group, and now we'd like that setting gone. How do I get rid of it with the Claude API?**

Use the endpoint called Remove Plugin Installation Setting. An installation setting is part of what says which members an organization-owned Plugin is for, and this call removes the Plugin's own setting for one RBAC Group, as in your case, or for the whole organization:

```
DELETE /v1/organizations/plugins/{plugin_id}/installation_settings/{target}
```

The path is identical to the one used by Set Plugin Installation Setting. The two differ in HTTP method: `POST` sets or changes a setting, and `DELETE` removes it.